Resending the original messages unchanged is not always enough to redeem a Claude refusal's credit token. When two conditions hold together, the fallback model has to pick up the partial answer instead, which the retry supplies as a last assistant message. The first condition is that server tools executed during the refused request. The second is a value of `true` in the refusal's `stop_details` for `fallback_has_prefill_claim`, a field of the fallback credit beta on the Messages API. A retry that starts fresh in that case can't use the token.